**Sending a photo and a voice note to the model**

A field-inspection company has a server that already asks the connected app's model to comment on written notes. Diego must fix the path for photos and voice recordings, where someone had pasted file paths into the message text.

The server relies on Model Context Protocol (MCP) Sampling, which lets servers request model output via the client. Text blocks carry a `text` string. Image and audio blocks instead carry base64-encoded `data` and a `mimeType`:

```json
[
  { "type": "text", "text": "The message content" },
  { "type": "image", "data": "base64-encoded-image-data", "mimeType": "image/jpeg" },
  { "type": "audio", "data": "base64-encoded-audio-data", "mimeType": "audio/wav" }
]
```

Diego encodes each file as base64 and places it in `data`. Because Sampling is deprecated as of protocol version `2026-07-28`, his existing server should migrate to integrating directly with LLM provider APIs, and new implementations should not adopt Sampling.